# Briefing: Article 5 Prohibited Practices in the ai-governance-legal Inventory

**Subject.** The `/ai-inventory` skill of the ai-governance-legal plugin (anthropics/claude-for-legal on GitHub) records each AI system's risk tier under the EU AI Act. The first thing its tier check looks for is a practice prohibited by Article 5.

**Status of the list.** The skill calls its entries "Summaries, not definitive text" and tags them for verification against the current Article 5.

**Practices listed.** Five of the eight concern manipulation, scoring, scraping and policing:

- subliminal or deceptive techniques that materially distort behavior
- exploitation of vulnerabilities (age, disability, socio-economic status) to materially distort behavior
- social scoring by public authorities that leads to detrimental treatment
- scraping of facial images from the internet or CCTV for databases
- predictive policing based solely on personality traits

The other three concern biometrics and emotion:

- real-time remote biometric ID in publicly accessible spaces for law enforcement, subject to narrow exceptions
- biometric categorization that infers race, political opinions, union membership, religious or philosophical beliefs, sex life or sexual orientation
- emotion recognition in the workplace or education, with medical and safety exceptions

**Action on a match.** The skill directs Claude to do three things. The tier becomes `prohibited`, the use case is flagged as stop, and the matter goes to the governance team's prohibited-practice workflow.

**What gets recorded.** As with any tier, Claude writes the value along with `tier_basis`, a single sentence that cites the article or Annex entry that matched and carries the tag `[verify against current AI Act text]`.